**Finding out which memory store was deleted**

Once a Claude API memory store is deleted through the beta call `DELETE /v1/memory_stores/{memory_store_id}`, the store, its memories and its versions can no longer be retrieved. The response still reports the store's `memstore_...` identifier, so the caller can see which store is gone. That identifier is read from the `memory_store_id` field of the `BetaManagedAgentsDeletedMemoryStore` object.